About 60 characters is the ceiling for a page title, and the first words should be whatever the customer is searching for. In "Commercial HVAC Service in Bergen County NJ | Okonkwo Mechanical," the service and location come first and the business name follows, unlike a title that starts with "Home" and spends its length on a slogan. A title should also be unique and tell the reader what the page is. These rules come from content_rewrite.md in the seo-ai-visibility skill of Anthropic's small-business plugin.